"What goes after `Bearer`?" asks a contractor who is wiring a link-status lookup into a solar-installer proposal generator. She has the customer's profile ID and the app's client ID, but no credential.

In Claude Platform OAuth linked billing, which is in beta, `GET /v1/user_profiles/{id}` is authenticated as the app's operator service account. The app's workload obtains that account's access token through Workload Identity Federation, and the federation rule that issues it needs the `workspace:developer` scope. That scope is the default.

She can put the token in `ANTHROPIC_AUTH_TOKEN` and send `authorization: Bearer $ANTHROPIC_AUTH_TOKEN` from cURL. The variable belongs only in the place where cURL runs. If the Anthropic SDK or CLI can see it, they use that token in place of federation.